Contract review, agreement drafting and system integration for in-house legal departments are the three areas covered by the AI-powered legal technology that Wordsmith builds. The company designs it for a business's own legal team, so that the team can serve the rest of the business more effectively. In Anthropic's customer case study, Wordsmith is categorized as a small company in the legal industry, located in Europe, with Claude Code as the listed product.